Tana is a product listed in the Claude marketplace on claude.com. Its entry carries the tagline "Your meetings, decisions, and docs as Claude context," which names the three kinds of material the connection is meant to supply to Claude. According to Tana's own description in the listing, the product turns meetings into shipped work and structured knowledge. The page offers an "Add to Claude" link for connecting the two.